**I've done literature reviews for years, and I don't accept a claim I can't trace. My understanding is that Wiley Scholar Gateway is meant to let me check what Claude tells me against real research. Is that the idea?**

Yes, that matches what the Claude marketplace listing for Wiley Scholar Gateway says. The connector searches current literature from Wiley journals and returns evidence-backed answers with complete source metadata, and the listing states that this lets you verify that claims are backed with sourced research. It describes the result as "ensuring your Claude-assisted research meets professional research standards." That wording is the listing's own claim about the product. In its account, you are the one who does the verifying, and the connector supplies the material for it: peer-reviewed sources, verifiable citations and DOI (digital object identifier) links.